**Permit portals and an old drafting program**

An architecture studio wants an agent for two chores: checking permit status on city websites, and exporting drawings from a desktop drafting application. The developer is unsure whether one mechanism handles both and how much wiring she must write.

Claude Platform offers a tool for each surface. The browser use tool lets Claude navigate, read and interact with webpages in your own browser environment, which matches the permit portals. The computer use tool gives Claude screenshot, mouse and keyboard control of a desktop environment, which matches the drafting program.

For the wiring, the Python and TypeScript SDKs include browser and computer use toolsets. These are classes that connect either tool to a browser or desktop. You supply that browser or desktop yourself, so the studio still provides the machines that the agent operates.